From February 5, 2027, Access Transparency log checkpoints carry both an ECDSA and an ML-DSA-65 signature, and the beta log's key set gains an `ml_dsa_65` entry once that key signs. Verification code has to tolerate several signature lines on one checkpoint. It also has to look at each key's `algorithm` first and pass over unsupported ones without parsing their `verifier_key`, the C2SP note-verifier string. These changes fall to teams that maintain their own verifier, and they are due ahead of that date.